In PowerShell, `ant '@completion' pwsh` is the starting point for two commands that set up completion for the `ant` CLI, the Claude API's command-line tool. The first loads the script, and the second makes it persist across sessions:

```powershell
ant '@completion' pwsh | Out-String | Invoke-Expression
ant '@completion' pwsh >> $PROFILE
```

Note the single quotes around `@completion` in both lines.